**Having Claude plan before it builds a program workbook**

A program framework becomes more sophisticated when its structure is planned, its logic connections are tested and its implementation challenges are considered ahead of construction. A person who wants Claude to do that groundwork before producing an Excel program design toolkit can encourage it through one setting: open Claude's model menu and select a higher effort level.